# Review: correcting a team's migration note for Claude Desktop

A team lead drafted a note for members moving to Claude Desktop connected to Claude for Government. Some members import from Claude for Government Web, and others import a zip file exported from an older computer. Three statements need correction.

> "Your web conversations will always show up in Chat."

This depends on settings and version. If the organization's settings don't give a member Chat when the web app import runs, the conversations become Cowork tasks. If Cowork is off too, the sidebar doesn't list them, and the member should ask the administrator for Cowork. On Claude Desktop versions earlier than 1.28929.0, the conversations always become Cowork tasks.

> "After the import, Claude can read your project folders in Chat right away."

In Chat, Claude has no read access to a folder that the import put on a project until the member adds that folder to the project again. The note should list this as a step.

> "Artifacts move with the zip file."

They don't. The export leaves artifacts out, apart from the output files that Claude built them from, so an artifact in an imported chat or task opens an empty side panel. The member can ask Claude in that chat or task to make it again. To keep a design or deck, export it first.

**Suggested wording:** "Conversations can arrive as Cowork tasks, depending on your settings and version. Add imported project folders again before using them in Chat. Ask Claude to remake any artifact that opens empty."